Setting `time_bucket_width` to `1d`, or leaving it unset, lets a Usage and Cost Analytics API request that groups by project or project tag include up to 5 project tags in `group_by[]`. The longest range is 31 days when no other dimension is grouped, and 3 days when one is, such as `model`. Every dimension counts as another dimension except `claude_project_id`, project tags, `cost_type` and `token_type`. These limits belong to the beta with header `analytics-usage-cost-2026-08-24`.